Having seen that nobody can hard-delete old versions in one folder, a developer at an online photo-printing shop assumes that the whole Claude-connected Amazon S3 bucket has the same shield, and writes that in the team wiki.

The wiki entry overstates it. For Enterprise Frontier Safeguards (EFS, beta) customer-owned storage on Claude Platform, the bucket policy's `NobodyHardDeletesSlabVersions` statement denies `s3:DeleteObjectVersion` under `slab/`, and other prefixes have no equivalent statement.

Certain roles can therefore remove data permanently. The media-erasure role can permanently delete object versions under `media/`. The transcripts and review roles can permanently delete Transcripts, Safety Cases, summaries, and Safety Notices. One category is out of their reach: they can't permanently delete the responses that the shop's own team wrote. A corrected entry would limit the version protection to `slab/` and list which role can erase which kind of file.